A team shipping an agent as an internal chatbot, an IDE extension or a desktop app can give it the same kind of history sidebar that Claude Code Desktop and the VS Code extension have. Both of those sidebars follow the session browser pattern, in which past conversations are read from transcripts on disk and organized for display. The building blocks are the Claude Agent SDK's session management functions, included in Python's `claude-agent-sdk` since v0.1.51.